**Copying the sample build command for an MCP tunnel image that trusts our forward proxy. Which parts are placeholders? `linux/amd64` looks like a fixed requirement.**

It's a value to replace. Here is the `tunnel-client` command for a Claude Enterprise MCP tunnel:

```bash
docker build --platform linux/amd64 --build-arg IMAGE=us-docker.pkg.dev/anthropic-public-registry/images/tunnel-client@<client-digest> \
  -t registry.example.corp/tunnel-client:<chart-version>-1 . &&
  docker push registry.example.corp/tunnel-client:<chart-version>-1
```

Change `linux/amd64` to the platform of your nodes or host, and `registry.example.corp` to your registry. `<client-digest>` is the digest that you verified. `<chart-version>-1` is only an example tag: pick your own, and use a new one for each build. The `tunnel-gateway` command follows the same pattern with `<gateway-digest>`. Run only the builds that your inspection choice needs.